# Worked Example: Reading a Child Thread That Hit a Tool-Use Limit

A developer inspects a Managed Agents session on Amazon Bedrock (beta API) in which a child thread stopped early. In this example, the events involving the child have these types, in order:

```text
1. session.thread_created
2. session.thread_status_running
3. session.error
4. session.thread_status_idle
```

**Event 1** records the creation of the child thread. It is written to the parent thread's output stream so that clients observing the session see the new child.

**Event 2** says the thread has started executing. The event is emitted on the thread's own stream, and because this thread is a child, it is cross-posted to the primary stream.

**Event 3** carries `BetaManagedAgentsToolUseLimitReachedErrorObject`. The developer's first guess, a failed model request, is wrong: this object means the turn ran into a tool-use limit. The `message` field identifies which one. It may be the cap on tool-use rounds, each round being one tool-calling model response plus the execution of its tools. It may instead be the cap on consecutive responses that each request a single tool call and are cut off by the model's output or context limit before the call is complete. In that second case none of the cut-off calls ran.

**Event 4** shows the thread yielding; like event 2, it appears on both streams. After this error the stop reason is `retries_exhausted`, and a child thread then terminates. The next `user.message` starts a new turn.

Two conditions would change the trace. With `async_tools` enabled on the session, the thread can stay `running` before it goes idle. With a tool call still waiting on the client, the thread can go idle with `requires_action` and not terminate.